**For a chat that has lived through two prompt versions, shouldn't I pin it to the version it started with?**

Pin it to the version of its last successful request. On Claude models with preserved thinking, such as Claude Opus 5.5, a conversation's newest thinking was produced after the `system` and `tools` it most recently succeeded with. If it began on v1 and last succeeded on v2, going back to v1 would make that thinking invalid, so keep sending v2 when v3 ships.

Any release that alters the system prompt or tools is a change to running conversations, and even the fix that makes your code append-only can be one. Safety changes still have to reach them: append a `tool_removal` block (sent in a system message, with its beta header) or a system message.